**Has Anthropic written anything official on setting up CLAUDE.md files? I'm new to Claude Code and want a place to start.**

Yes. Anthropic published a guide titled "Using CLAUDE.md files: Customizing Claude Code for your codebase" on November 25, 2025. It describes itself as a practical guide for using CLAUDE.md files to optimize your use of Claude Code. CLAUDE.md is the configuration file that gives Claude persistent context about your project. The guide walks through how to structure that file, shares best practices, and offers tips for getting the most out of Claude Code. Its listed reading time is 13 minutes.